A tech lead, Dmitri, wants an agent to review pull requests. His first draft scripts every move, down to which file to open first, and it fits poorly when a change is organized differently.

Review is work where several approaches are valid and variation is tolerable, and in that situation an Agent Skill should give the agent freedom. The skill's instruction file, `SKILL.md`, can name what to look for and leave the exact steps open:

```markdown
## Code review process

1. Check all database queries for SQL injection (use parameterized queries)
2. Verify authentication checks on every endpoint
3. Look for race conditions in concurrent code paths
4. Confirm error messages don't leak internal details
```

Dmitri keeps tight, prescriptive wording for other cases: fragile operations, work where consistency matters, or steps that must happen in a fixed order.